A form-builder product lets customers add fields while chatting with Claude, so the inputs of its `submit_form` tool change mid-session. Overwriting the schema in `tools` can invalidate earlier thinking on models with preserved thinking.

For a tool whose schema changes, or one the application learns of only later, the Claude API accepts a definition inside a `tool_addition` block of a system message. This beta needs the header `inline-tools-2026-09-15`, on a platform that supports it:

```json
{
  "role": "system",
  "content": [
    {
      "type": "tool_addition",
      "tool": {
        "type": "tool_definition",
        "definition": {
          "name": "submit_form",
          "description": "Submit the customer's form.",
          "input_schema": {
            "type": "object",
            "properties": { "company": { "type": "string" } },
            "required": ["company"]
          }
        }
      }
    }
  ]
}
```

The top-level `tools` array stays as first sent. The message goes after the newest user message and remains there on every later request.